An SDK is optional for working with persistent agent memory in Claude Managed Agents (memory stores, public beta). From a shell, the CLI offers `ant beta:memory-stores ...`. From an HTTP client, a `POST` to the base path creates a store, while `GET` on `/{memory_store_id}/memories` lists its text files and `GET` on `/{memory_store_id}/memory_versions` lists its immutable change snapshots. A `POST` on `/{memory_store_id}/memories/{memory_id}` addresses a single memory. All of these paths hang off `/v1/memory_stores` and take the beta header `agent-memory-2026-07-22`, which must not be combined with `managed-agents-2026-04-01` (the result is a 400).